On a concert ticket resale board, the list of banned topics lives inside one long sentence of the moderation prompt. Whenever the rules change, the developer edits that sentence by hand, and the prompt that screens a day's seller posts through the Claude API gets harder to read.

For batch moderation, where several messages share one prompt, the unsafe categories belong in a Python list. They are joined one per line and placed inside `<categories>` tags, after the opening instruction:

```python
unsafe_categories = ["Hate", "Non-Violent Crimes", "Violent Crimes"]
unsafe_category_str = "\n".join(unsafe_categories)

assessment_prompt = f"""Determine the messages to moderate, based on the unsafe categories outlined below.

Messages:
<messages>
{messages_str}
</messages>

Unsafe Categories:
<categories>
{unsafe_category_str}
</categories>"""
```

Here `messages_str` holds the posts, each in a `<message id=...>` tag. The response format follows, and the finished prompt goes to `claude-haiku-4-5-20251001` as one user message.